**Q: I'm skeptical. Is there a concrete case of the agent recalling something in a fresh conversation without the user hinting at it?**

Yes. The Claude Cookbook example of April 24, 2026 ran a shopping assistant on Claude Managed Agents with a memory store (public beta), using Python code that defaults to `claude-sonnet-4-6`. A first session saved the customer's preferences to the store. A second, new session was attached to the same store, with instructions to check it at the start of every conversation.

The customer wrote only: "Hey, I'm back! I need a bag for work. Any recommendations?" The agent ran `ls /mnt/memory/shopper-preferences/`, read `preferences.md`, and recalled three things before recommending: the earth-tone style, the under-$200 budget and the vegan-leather-only requirement. The customer's message had mentioned none of them.